Content quality and depth were what stood out to one startup's team when it started working with Claude in 2023, at a point when API access was not yet available. Its CEO and co-founder, Raoul Plickat, described the effect this way: "It gave us a level of confidence in AI-generated content that we had not experienced with other models at the time." The comparison is his and refers to that early period. The startup is Pressmaster, which Anthropic's case study describes as an early Claude adopter.